**Carrying leftover blocks into the next thread**

A news-briefing assistant uses web search on a message thread (beta `message-threads-2026-08-12`). When threshold compaction (beta `compact-2026-01-12`) fires, the response holds server tool blocks as well as the `compaction` block, and the developer's code copies the whole response into the create request as its only message. The reply looks fine; the next continue request returns a 404 error.

The Claude API might serve such a request without storing it. Two placement rules prevent this: the block sits in an `assistant` message with no messages before it, and the request doesn't end with an `assistant` message containing anything besides the block.

```json
"messages": [
  {
    "role": "assistant",
    "content": [{ "type": "compaction", "content": "Summary of the briefing so far..." }]
  }
]
```

Recent turns may follow that message if the request ends with a `user` message.